Semantic versioning, or SemVer, generally governs releases of the Anthropic Go SDK for the Claude API, with two exceptions in which a backward-incompatible change may ship in a minor version. The first covers library internals that are technically public but are not intended or documented for external use. The second covers changes that aren't expected to affect the vast majority of users in practice.